A page counter that goes 1, 2, 3 sits at the heart of a museum consortium's export script, which collects the conversations staff have with Claude apps on their own computers. The Compliance API's local session list, `GET /v1/compliance/apps/sessions/local` (Claude Enterprise only), pages with tokens instead. Each response carries a `next_page` value, which the script sends as the `page` query parameter of the following request:

```bash
curl --fail-with-body -sS -G \
  "https://api.anthropic.com/v1/compliance/apps/sessions/local" \
  -H "x-api-key: $ANTHROPIC_COMPLIANCE_ACCESS_KEY" \
  -H "anthropic-version: 2026-10-21" \
  --data-urlencode "page=page_AAEfQx7mPdLkq9Rt2VwHbZk"
```

The loop ends when `next_page` is `null`. No `has_more` field exists to check, and paging moves forward only. The whole walk should finish within 24 hours of its start. An older cursor is still accepted, but it is re-evaluated against the current retention boundary, so sessions whose oldest retained activity is about to age out can be skipped.